Someone holding only a phone, or working in Claude on the web, can still start a browser task. The condition lies on their computer: Claude Desktop (macOS, Windows, or Linux in beta) must be online. While it is, web and mobile users have access to the browser that runs in the desktop app's side panel, known as the built-in browser.